The Saily MCP server, which connects AI agents to the eSIM store Saily, offers two ways to finish a purchase. In the first, the agent searches plans, creates a checkout session, and completes the purchase using Shared Payment Tokens (SPT) via Stripe's agentic commerce infrastructure. In the second, the user is redirected to the Saily website and completes checkout there directly. Saily's Claude marketplace listing presents the website redirect as an alternative to agent-completed payment.